**Custom executables in Claude Code Action**

`path_to_claude_code_executable` and `path_to_bun_executable` are inputs of Claude Code Action that point it at your own executables. Common uses are Nix/NixOS environments, Docker containers with pre-installed executables, custom build environments with specific version requirements, and debugging particular versions. The action skips automatic installation when custom paths are provided, so the executables must be available in the GitHub Actions environment. An older Claude Code version may cause problems if the action uses newer features, and an incompatible Bun version may cause runtime errors.

```yaml
- uses: anthropics/claude-code-action@v1
  with:
    anthropic_api_key: ${{ secrets.ANTHROPIC_API_KEY }}
    path_to_claude_code_executable: "/path/to/custom/claude"
    # ... other inputs
```